Cloud identity is one credential source for the self-hosted Agent Proxy (public beta), the proxy you run for Claude Code sessions in a self-hosted environment. On AWS or Google Cloud, the proxy can sign requests or get tokens as the identity of the machine or pod it runs on. Calls made with this identity can return secrets or credentials to the session. Keep secret stores and other risky hosts out of that identity's entry in the secrets file, the YAML file on the proxy's machine.